Who runs the service is the question that separates the two AWS routes to Claude, by Anthropic's account. If AWS acts as the data processor, the service is Claude on Amazon Bedrock. Where the infrastructure is managed by Anthropic instead, the service is Claude Platform on AWS, even though customers authenticate and pay through AWS.